To handle a DMCA matter, Claude needs to know which copyright registrations exist (if any), which approval row applies, what work-product header and role to use, and whether the user is a lawyer. Those answers sit, in that order, under `## IP practice profile`, the `Approval matrix → DMCA takedown (ordinary)` row of `## Enforcement posture`, `## Outputs`, and `## Who's using this`. All four headings belong to one file:

```
~/.claude/plugins/config/claude-for-legal/ip-legal/CLAUDE.md
```

That file is the context loaded by the takedown skill of the ip-legal plugin in Anthropic's claude-for-legal repository.